**Q: Okay, I've been asked to get our company signed up for Anthropic's new Enterprise Frontier Safeguards and honestly don't know where to begin. How do we ask for it, and what kind of account is it meant for?**

Start with the form in Anthropic's announcement, which is how eligible customers request access to Enterprise Frontier Safeguards (EFS). As for accounts, the Claude changelog entry dated September 1, 2026 listed EFS for two account types, Enterprise and API, and filed it under the Security department. Requests were open to eligible customers from that date, while Anthropic said the rollout of EFS would start later in fall 2026.